**Q: Added a path rule for my git host in srt. Now the host is refused. Why?**

Check TLS termination. The Anthropic Sandbox Runtime (srt) refuses a host whose requests a network rule has to read unless two conditions hold: `network.tlsTerminate` was set when the proxy started, and its `excludeDomains` list leaves that host out. `tlsTerminate` is the experimental setting that terminates HTTPS connections in-process so srt can see the decrypted requests, and hosts in `excludeDomains` are tunnelled opaquely instead. An empty object is enough to set it:

```json
"tlsTerminate": {}
```

Tunnels that hide the requests are handled separately. An SSH or SOCKS tunnel to that host is asked about, or refused where a deny rule names the host.